# Defined Terms in the k12-teacher-skills CLA

Section 1 of the Individual Contributor License Agreement v2.2 for Anthropic's k12-teacher-skills project fixes the meaning of several words. Two of them settle who is bound, and the others settle what is covered.

The party making the agreement with Anthropic, PBC is called "You" (or "Your"). This is either the copyright owner or a legal entity that the copyright owner has authorized. When a legal entity contributes, it is grouped with every other entity that controls it, is controlled by it, or is under common control with it, and the whole group is considered a single Contributor.

That grouping depends on "control", which has three alternative meanings. The first is the power, direct or indirect, to cause the direction or management of the entity, whether by contract or otherwise. The second is ownership of fifty percent (50%) or more of the outstanding shares. The third is beneficial ownership of the entity.

A "Contribution" is any original work of authorship that You intentionally submit to Anthropic for inclusion in, or documentation of, any of the products that Anthropic owns or manages. Those products are called the "Work". Modifications or additions to an existing work fall within the definition.

The word "submitted" reaches any form of electronic, verbal or written communication sent to Anthropic or its representatives. The examples given, which are not an exhaustive list, are electronic mailing lists, source code control systems and issue tracking systems managed by, or on behalf of, Anthropic for the purpose of discussing and improving the Work. Communication that You conspicuously mark or otherwise designate in writing as "Not a Contribution." is excluded.